Sensitive values in a Claude Office add-in manifest do not travel as query parameters. They sit after the `#` in the taskpane URL, while the remaining settings use the query string. The keys treated as sensitive are `mcp_servers`, `inference_headers`, `otlp_headers`, `google_client_secret`, `azure_api_key` and `gateway_token`. This is how `build-manifest.mjs` in the claude-for-msft-365-install plugin lays out the URL, and administrators holding manifests from earlier versions are told to regenerate them and deploy them again.